**`server_timeout_minutes` (Claude API, beta)**

`server_timeout_minutes` sets how many minutes the server works on a request, for instance one in a beta Message Batch. It takes an integer from 15 to 60 and defaults to 60. The value is an upper bound, not a precise one. A request still running at the timeout ends in a `timeout_error`. If `resumption` is enabled, it ends with `stop_reason: "server_timeout"` instead, except when it has no new output or the server cannot stop it cleanly. A client using `resumption` can set its own timeout to the same value.

```json
{"server_timeout_minutes": 30}
```